**Private keys and Google Cloud service account keys in organization settings**

A private key or a Google Cloud service account key saved in your organization's settings stays with Anthropic. The self-hosted Agent Proxy for Claude Code sessions gets only a token made from the key, and the provider sets that token's lifetime. This differs from a static secret such as a password or bearer token, which goes to the proxy itself when a request needs it.